An operations engineer notices that her server still holds entries for Zoom calls that ended hours ago. She wants each stream cleaned up when its call finishes.

The Zoom plugin's RTMS lifecycle guide, in anthropics/knowledge-work-plugins, ties cleanup to webhooks. RTMS streams Zoom media over a signaling and a media WebSocket, and the end of a session arrives as `meeting.rtms_stopped`, `webinar.rtms_stopped` or `session.rtms_stopped`, depending on the product. The handler answers HTTP 200 first. It then uses `rtms_stream_id` to close both connections and remove them from its tracking maps.

```javascript
const RTMS_STOP_EVENTS = ['meeting.rtms_stopped', 'webinar.rtms_stopped', 'session.rtms_stopped'];

app.post('/webhook', (req, res) => {
  res.status(200).send();
  const { event, payload } = req.body;

  if (RTMS_STOP_EVENTS.includes(event)) {
    const streamId = payload.rtms_stream_id;
    signalingConnections.get(streamId)?.close();
    mediaConnections.get(streamId)?.close();
    signalingConnections.delete(streamId);
    mediaConnections.delete(streamId);
  }
});
```